`$schema` is an optional key in both the `inputSchema` and the `outputSchema` of a Model Context Protocol (MCP) `Tool`, and it declares the JSON Schema dialect. In the 2026-07-28 version of MCP, leaving it out means JSON Schema 2020-12. Supplying it selects a dialect explicitly, as this draft-07 `inputSchema` does:

```json
"inputSchema": {
  "$schema": "http://json-schema.org/draft-07/schema#",
  "type": "object",
  "properties": {
    "a": { "type": "number" },
    "b": { "type": "number" }
  },
  "required": ["a", "b"]
}
```